Claude Code CLI version 2.1.199 is the version from which Claude Enterprise model access settings apply in Claude Code. These settings determine which Claude models a member can use and the maximum effort level on each. With 2.1.199 or later, the picker reflects them. Members on earlier CLI versions still see disabled models and effort levels in the picker, but any request that uses one of them is rejected.